**Structurally, a Claude Code plugin skill needs a SKILL.md with `name` and `description` in the frontmatter, right? Anything else to check?**

That's right, and the frontmatter must be valid YAML. The validation checklist in the skill-development skill, part of Anthropic's plugin-dev toolkit, has four structure checks:

- A SKILL.md file exists with valid YAML frontmatter, the metadata block at the top of the file.
- The frontmatter has `name` and `description` fields.
- The Markdown body is present and substantial.
- Every referenced file actually exists.

So two checks go beyond the frontmatter. A skill with correct metadata but almost no body fails, and so does one whose SKILL.md points to a path such as `references/patterns.md` when that file was never created.